**Worked example: reading production rows in the claude-for-manufacturing consolidated dataset**

The contract for the consolidated dataset, the workbook emitted by the `data-consolidate` skill in the claude-for-manufacturing plugin, includes these `production_output` rows:

```
site,source_system,source_ref,as_of,join_status,mismatch_class,
production_wo,production_wo_verbatim,part_number,part_number_verbatim,
part_revision,qty_good,qty_scrap,uom,shift

Fairview,mes_export,prod-output-20260907.csv:412,2026-09-07T14:22:00-04:00,
matched,,WO-88201,WO-88201,PN-4471-B,PN-4471-B,,486,14,each,2

Fairview,mes_export,prod-output-20260907.csv:413,2026-09-07T15:03:00-04:00,
normalized,2,WO-88202,wo 88202,PN-4471-B,4471B,,240,0,each,2
```

The first five columns, `site`, `source_system`, `source_ref`, `as_of` and `join_status`, are required on every entity tab. `mismatch_class` is one of three nullable columns on every tab, along with `contradicted_by` and `integrity_flags`. Each `as_of` carries a zone and says when the originating system recorded the row, not when it was read.

Anyone quoting 486 good units can point to `mes_export` and `prod-output-20260907.csv:412`. The contract requires every number to name its origin, and `source_ref` supplies a file and row or a connector record ID. A figure read from a raw export must carry its file and row too.

The second row shows join keys as pairs. `WO-88202` sits beside its verbatim form `wo 88202`, and `PN-4471-B` beside `4471B`. Six keys are paired with a `_verbatim` column this way: `part_number` (any tab keyed by part, including `inventory`), `production_wo` (production tabs), `sales_order` (sales tabs), `lot_number` (lot and inspection tabs), `asset_id` (asset, downtime and maintenance tabs) and `supplier_id` (`purchase_orders`).

These rows are `matched` and `normalized`. The other statuses are `unmatched`, `duplicate` and `proposed_normalization`. A row in that last state matches only once a proposed fix (classes 2 to 5) is approved. It turns `normalized` on a yes and is not joined before then.